Reading through a finished Claude message batch in C# means handling result items one by one in an asynchronous loop. For each item, the code learns which request it concerns from `CustomID` and what happened to the request from `Result`. In the Anthropic C# SDK's Message Batches API, that loop is an `await foreach` whose sequence comes from `client.Messages.Batches.ResultsStreaming`, called with the batch ID.

```csharp
await foreach (var item in client.Messages.Batches.ResultsStreaming(batch.ID))
{
    if (item.Result.TryPickSucceeded(out var ok))
    {
        Console.WriteLine($"{item.CustomID} succeeded");
    }
}
```